Neither the audit log export nor the Activity Feed records sign-ins to apps such as Claude Code, which matters when a Claude Enterprise member was partway through one at the moment of being signed out. A sign-in already under way can still complete during the sign-out or as much as 5 minutes afterward. For an app sign-in, resend after those 5 minutes. In other cases, resend when either record shows the person signing in afterward. The request to repeat is the Admin API's beta `POST /v1/organizations/users/{user_id}/sign_out`.